**`inline-tools-2026-09-15`: the second header for late-joining servers**

`inline-tools-2026-09-15` is the extra beta header that makes it possible to add a remote Model Context Protocol (MCP) server partway through a Messages API conversation. It accompanies an MCP connector header that supports pinned tool lists, meaning `mcp-client-2026-09-15` or `mcp-client-2026-11-21`. The two names share the `anthropic-beta` HTTP header, separated by a comma:

```
anthropic-beta: mcp-client-2026-11-21,inline-tools-2026-09-15
```